**Thirty days of idle Claude processes on our remote boxes is too long. The time limit I read about was in a third-party provider guide, so is it off-limits for us on Claude accounts?**

You can use it. On a Linux remote machine, an administrator can cap how long the processes from Claude Desktop's SSH sessions, meaning Claude Code and the Desktop helper it runs under, keep running with no connection. The instructions are in a guide written for third-party providers, but the limit also takes effect when users sign in with a Claude account. Setting it lets the processes end sooner than the 30 days without a Desktop connection after which the helper stops by itself.